# The Claude Code status line

At the bottom of the Claude Code interface there is room for a bar whose contents you control, called the status line. It works as a simple pipe. You name a shell script in your settings, Claude Code runs that script and passes it JSON data about the session on standard input (stdin), and the text that the script prints becomes the bar. Any shell script will do, so the bar can show anything you want to track.

Four situations make a status line worth having. You may want to watch how much of the context window is used while you work. You may need to keep track of what a session costs. You may run several sessions and need to tell one from another. Or you may want the git branch and git status to stay in view at all times.

The bar occupies a row of its own, placed above the built-in footer badges, and those badges remain where they were. There is one side effect: once a custom status line is configured, Claude Code drops some of its footer hints, including `? for shortcuts` and the `hold space to speak` hint for voice dictation.

You don't have to write the script yourself. The `/statusline` command takes a plain-language description of what the bar should show:

```text
/statusline show model name and context percentage with a progress bar
```

Claude Code then generates a script file in `~/.claude/` and changes your settings so that the script is used. If it asks for permission to edit files during this setup, approve the prompts.